A Claude Code plugin, as defined in the plugins reference of the claude-automation-recommender skill, is an installable collection of skills, commands, agents and hooks. That skill ships in the claude-code-setup plugin in the GitHub repository anthropics/claude-plugins-official, and it scans a codebase to recommend Claude Code automations. According to its reference, a plugin is installed with the `/plugin install` command:

```bash
/plugin install <plugin-name>
```